**Q: Is there any SQL that simply won't run through the Snowflake SQL API? I was hoping to upload files to a stage with it.**

Stage uploads won't work that way. The snowflake-api skill in Anthropic's claude-tag-plugins repository notes that `PUT` and `GET`, the SQL statements that transfer files to and from a stage, do not work through the Snowflake SQL API. Use a driver for those. The `GET` meant here is the file-transfer statement, not the HTTP method that polls a statement's status and fetches its results. The same reference adds that some stored procedures that return Arrow-format result sets also fail through the SQL API.